**Q: I've always used `!routines` to see what Claude runs in a channel, but a colleague says it's `!scheduled`. Which is correct?**

Both work. In Claude Tag the command is now `!scheduled`, and `!routines` is its earlier name, which behaves the same way.

```text
@Claude !scheduled
```

Run it in a Slack channel and Claude replies in the thread with the routines set up there. Routines are the standing work Claude runs in the channel: scheduled jobs, watched channels, and similar ongoing work. The list covers only that channel's routines. The command isn't among those that work in a Slack Connect channel, one shared with another company.